**`per-turn-control-2026-07-01`**

`per-turn-control-2026-07-01` is a beta value that Claude Code began to send with newer models in Claude Desktop v19.28495.1 (2026-12-15), for third-party (3P) deployments. A gateway may refuse the value, and messages then fail. In that case, set `toolSearchEnabled` to `false`. The setting leaves this beta value out of requests, at the cost of turning off tool search as well.